Misstated resolutions, missing disclosures, quorum defects and privilege leakage in discussion summaries are the risks a non-lawyer is told to raise with an attorney before adopting unreviewed minutes. The same brief sets out the board's decisions, which parts of the draft are still placeholders, and any flagged attendance, quorum or conflict notes. Its questions for the attorney concern discussion depth for that board's practice, segregation of exec-session notes, and items needing more documentation. Claude is instructed to supply this brief by board-minutes, a corporate-legal plugin skill in Anthropic's claude-for-legal repository.